Session management in Claude lets a user view and manage every device and browser where their Claude account is currently logged in. A session is one such login. The feature supports account security: a user who sees a session they don't recognize, or who wants to log out of a device they no longer use, can terminate that session directly. Termination logs the device out of the Claude account, but it does not log the device out of Claude Code.